The founder of a small web design agency tracks prospects in HubSpot. She wants a monthly answer to two questions: how often does the team close, and what is the work in progress worth once the odds are counted?

The report-builder skill in Anthropic's Small Business plugin covers both in a sample spec, a saved report definition, called "Monthly pipeline conversion". It is cross-source, using HubSpot and QuickBooks, and these two metrics are drawn from HubSpot:

```
Win rate          =  deals won / deals resolved             [HubSpot]
Weighted pipeline =  sum of (deal value x stage probability) [HubSpot]
```

Win rate divides deals won by deals resolved. Weighted pipeline multiplies each deal's value by the probability of its stage and adds up the results. The sample groups by deal stage and compares the prior calendar month with the month before.